To get a current ID token without a new sign-in, an app using signing in with Claude (in beta) sends a refresh. The token it gets back identifies the same person through an unchanged `sub` but carries fewer claims, with no `amr`, `email_verified`, `auth_time` or `nonce`. Validation for this token therefore skips the `nonce` check. The condition for receiving an ID token at all is that the refresh's scopes include `openid`.